A data engineer at a materials company is writing a weekly digest of admin changes. One record about Claude Science confuses him: the earlier value is null, and he is unsure whether to print "was blocked" or "was allowed".

The record comes from the Compliance API (`GET /v1/compliance/activities`), in the `updates` array of a `ClaudeOrganizationSettingsUpdated` activity:

```json
{
  "type": "claude_science_cloud_execution_disabled",
  "previous_value": null,
  "current_value": true
}
```

This type logs the organization setting that keeps Claude Science from running code in Anthropic-hosted cloud environments. Its name ends in `disabled`, so `true` means the restriction is in force. A null `previous_value` indicates that nobody had set the option for the organization before, and Claude Science was therefore not restricted by it. His digest should say that cloud execution was unrestricted by this setting and has now been blocked.